**When I ask Claude to classify a ticket, is it enough to send the ticket text and a list of label names?**

The Claude Cookbook guide "Classification with Claude" (published May 19, 2024), which uses `claude-haiku-5-5` from Python, puts more than that in its prompt. Its prompt template, the fixed structure that each classification request follows, combines three things:

- **The user query**, which is the ticket to be classified.
- **The class definitions**, which describe what each category covers. Account Management, for example, includes requests for login credentials or password resets.
- **Relevant examples from a vector database**, which are labeled training tickets found by similarity search.

Compared with your plan, the template supplies definitions in place of bare label names and adds retrieved examples. The guide crafts prompts this way to steer the model toward accurate, contextually relevant classifications.